When another model takes over partway through a streamed Claude API response, a recognizable run of four events appears. Suppose the open block has index 0: it ends with `content_block_stop`. Index 1 then gets a `content_block_start` directly followed by its `content_block_stop`, with no deltas between them, and an empty `text` block opens at index 2. The delta-free block at index 1 has type `fallback`, and it comes from server-side fallback, the beta feature that retries refused requests on another model.